**Q: I've had marketing advice before that boiled down to "this type of product sells well this time of year." Is the brief from the content-strategy skill in Anthropic's Small Business plugin going to be generic like that?**

The skill is written to avoid exactly that. Its brief is built from actual sales data and never from category assumptions, so general beliefs about how a type of product usually performs are not the basis for its recommendations. It also names specific products with specific numbers rather than speaking in broad terms. The skill's reference file lists both rules among the things that did not change when Shopify and Stripe were added as data sources.